**The Workspace object I got back from the Claude API has a `user_profile_id` filled in. Is that just informational?**

No, it places a requirement on your traffic. In the `BetaWorkspace` object returned by Create Workspace (`POST /v1/organizations/workspaces`), `user_profile_id` is the ID of the user profile attached to the Workspace, and it is null when the Workspace has no profile.

When a profile is attached, every inference request made through that Workspace must name that same profile. The API rejects a request that names no profile or names a different one. The attachment is also lasting: the profile can't be replaced or removed later, and it can't be deleted until every Workspace that has it is archived.